An application on Claude Sonnet 4.6 finishes a tool exchange, and the user asks a follow-up question. The thinking from that exchange is not required anymore, yet it stays in context, because Claude Sonnet 4.6 and later Sonnet models keep previous thinking blocks by default. On a stripping model such as Claude Haiku 4.5, the Claude API would have dropped the returned block by itself. Removing it on a model that keeps thinking takes thinking block clearing, one of the context editing strategies.